A backend developer at an events company wants each Zoom SDK signature token to expire seconds after it is handed out. She sets `iat` to the current time and `exp` ten seconds later, and wonders whether so narrow a gap will be accepted.

It may not be. The Zoom plugin, a partner-built plugin in Anthropic's knowledge-work-plugins repository, notes in its known-limitations reference that Zoom may require `exp - iat >= 2 hours`. Its workaround is to set `iat` in the past:

```javascript
const iat = Math.floor(Date.now() / 1000) - 7200; // 2 hours ago
const exp = Math.floor(Date.now() / 1000) + 10;   // 10 seconds from now
```

Backdating `iat` by 7200 seconds stretches the span between the two values past two hours, while `exp` still arrives 10 seconds from now. The result is a short-lived token that satisfies the validity requirement.